**First time operating this, so bear with me. We start self-hosted Claude Managed Agents with Docker Compose on one VM, and our agents launch big dynamic workflows. How do I give the server more room?**

With Docker Compose, you size the host, so in your case the VM. The `server.resources` keys in the server values file are the Kubernetes route.

How big the host should be depends on your load. With the default `scheduler.max_concurrent_turns`, a server runs up to 128 workflow agents at once, in addition to 128 other turns. Workflow agents are the ones started by the script that an agent writes for a dynamic workflow, which is a beta feature. If your runs often get near 128, provide 4 vCPUs and 8 GiB of memory per server, and 1 GiB extra if you use the Files API.